**`switch_tab`**

`switch_tab` is an action in the browser toolset of the Claude platform's beta Messages API. It takes one required string, `tab_id`, which names the tab to switch to, and it makes that tab the active tab. The active tab is the one that actions without a `tab_id` apply to. An input looks like this, with a placeholder value:

```json
{"tab_id": "<tab id>"}
```